**Q: Could someone show me skill names that pass and fail under the Agent Skills spec? Rules stick better for me with examples.**

These values for the `name` field in `SKILL.md` frontmatter are valid, each shown as it would appear in its own skill:

```yaml
name: pdf-processing
```

```yaml
name: data-analysis
```

```yaml
name: code-review
```

Each of the next three breaks one rule:

```yaml
name: PDF-Processing  # uppercase not allowed
```

```yaml
name: -pdf  # cannot start with hyphen
```

```yaml
name: pdf--processing  # consecutive hyphens not allowed
```

The valid names use lowercase words joined by single hyphens. `PDF-Processing` fails because of its capital letters, `-pdf` because of its leading hyphen, and `pdf--processing` because two hyphens sit side by side. A well-formed Agent Skills name must also match its parent directory's name.